**My parser searches for a plain `</session-context>` and never finds a match. What am I missing?**

The closing tag isn't plain: it repeats the `nonce` attribute from the opening `<session-context nonce="...">` tag, so your pattern has to allow for it. This block appears inside a `text` block in Compliance API transcripts (Claude Enterprise) from Claude Tag and the new projects experience, and it carries the session's instructions and context.

Position matters to a parser as well. The block usually opens the first `user` message, though not always, and it can be the entire message, leaving nothing after the closing tag. Handle that empty remainder. A person can also type these tags, so a match doesn't establish who wrote the text.